A site owner inspecting request headers might come across this User-Agent value:

```
Mozilla/5.0 (X11; Linux x86_64) AppleWebKit/537.36 (KHTML, like Gecko; compatible; Claude-Agent/1.0) Chrome/154.0.0.0 Safari/537.36
```

It is an example of what an Anthropic-hosted agentic browser sends, meaning a browser that some Claude products use for tasks a user directs. Pieces such as `Chrome/154.0.0.0` are not fixed and can differ from this sample. The identifying element sits inside the second set of parentheses: the Claude-Agent token.